**From a passing smoke test to the model comparison**

An attendee of Anthropic's "Picking the Right Model" workshop at Code with Claude who has no eval of their own can install Sierra's τ-bench tool-use benchmark and check the wiring with a cheap single-task run. When that smoke test has passed, one step remains before comparing models. According to the workshop's `TAU_BENCH_SETUP.md` guide, the attendee starts Claude Code inside the `tau2-bench` directory and asks it to run the workshop's skill for auditing and sweeping evals, which is named `eval-audit-and-sweep`.